**claude.ai logins and user profile IDs**

A claude.ai login is the wrong credential for Claude Code or the Claude Agent SDK when either one sends the `anthropic-user-profile-id` custom header. That header carries a user profile ID, the `uprof_` value that names one of your end customers. Authenticate with a credential from the organization that created the user profile. For sending IDs, any credential from that organization that can call the Messages API works. On Amazon Bedrock the custom header method doesn't apply, so contact your account team.